**Troubleshooting: Managed Agents sessions and deployments that behave unexpectedly**

These entries cover the Claude Managed Agents beta (`anthropic-beta: managed-agents-2026-04-01`). A deployment is a scheduled object that fires sessions, and `agent_with_overrides` is the form of the `agent` field that replaces agent settings for a session.

**The session is not using the effort level set on the agent.** Look for a `model` override inside `agent_with_overrides`. The agent's `effort` is not inherited by the override, and with none supplied the overriding model falls to its own default level. Use the object form of `model`, `{id, speed?, effort?, inference_geo?}`, and state `effort` there, where it will be applied.

**The agent's `inference_geo` pin is gone for one session.** The cause is the same override. Leaving `inference_geo` out of a `model` override clears the pin for that session. Include the value in the override and it is honored.

**It is unclear when a deployment will run, or why it is paused.** The CreateDeployment response carries `status` and `paused_reason`, along with `schedule.upcoming_runs_at`, the list of next fire times. Compare those times with the schedule you sent, checking all three of its keys:

```json
{ "type": "cron", "expression": "0 20 * * 5", "timezone": "America/New_York" }
```

**Scheduled sessions have no spending cap.** Fired sessions get their budget as a copy of the deployment's `budget`, so check whether the deployment has one. A deployment can be given a budget it never had, or have one restored after it was cleared, which an individual session does not allow. Remember the unit when you set it: the amount is in cents, so `"500"` is $5.